Tomás moves between a dozen small client projects in one repository, and each folder has its own environment variables managed with direnv. He wants his setup to react when the working folder changes during a Claude Code session, or when a file changes, without him stepping in.

Hooks are the mechanism for this: actions that Claude Code runs when a named event fires. Version 2.1.83 of Claude Code added two such events, `CwdChanged` and `FileChanged`. Going by their names, the first concerns the current working directory changing and the second concerns a file changing. They were added for reactive environment management, and direnv is the example given for that use. Tomás can attach his environment handling to these two events once he is running 2.1.83.